**Is MCP something outsiders can contribute to, and where does the code actually live?**

Yes. The Model Context Protocol (MCP) is an open source project, and it welcomes contributions from the community. You can get involved without having a change ready.

The work is spread over several GitHub repositories. The specification repository, at github.com/modelcontextprotocol/modelcontextprotocol, holds three things: the MCP specification, the MCP docs, and the Specification Enhancement Proposals (SEPs), which are the proposals used to change the protocol. The SDKs and tools are kept elsewhere. Each one has a repository of its own inside the `modelcontextprotocol` GitHub organization, so SDK code is not in the specification repository.